**Pre-deployment checklist: a pod on a self-managed Kubernetes cluster calling the Claude API with WIF**

Work through these items before a pod authenticates to the Claude API with Workload Identity Federation (WIF), the mechanism that accepts identity tokens from your own identity provider.

1. **Find out whether SPIRE Agent runs for the pod.** SPIRE is the open-source reference implementation of SPIFFE. If its agent serves the pod, the pod can present a JWT-SVID, a signed JSON Web Token carrying its SPIFFE ID. If the cluster has no SPIRE, the cluster's native projected service account tokens are the way in.

2. **For the no-SPIRE path, confirm the cluster type and credential.** WIF's Kubernetes option is meant for self-managed clusters, and the credential it presents is the projected service account token.

3. **For the SPIRE path, decode a token from inside the pod.** The pod must satisfy the registration entry's selectors and have the agent socket mounted. An unattested host shell gets `no identity issued`.

```bash
spire-agent api fetch jwt \
  -audience https://api.anthropic.com \
  -socketPath /run/spire/sockets/agent.sock \
  -output json \
 | jq -r '.[0].svids[0].svid' \
 | jq -rR 'split(".")[1] | gsub("-";"+") | gsub("_";"/") | @base64d | fromjson'
```

   Check that `iss` is the registered OIDC Discovery Provider URL, `sub` is the workload's SPIFFE ID, and `aud` contains `https://api.anthropic.com`.

4. **Check the configuration against the WIF reference.** It specifies the environment variables, profile configuration, validation rules and errors for WIF.

5. **Know where failures are explained.** A failed exchange can return an opaque `401` `authentication_error` with the message `Authentication failed`. The authentication history page in the Claude Console shows the deny reason. On the SPIRE side, the most common cause is a `jwt_issuer` value that differs from the registered federation issuer URL.